The token request is the MCP client's call to the authorization server near the end of the Model Context Protocol (MCP) authorization flow for HTTP-based transports, version 2026-07-28. It includes `code_verifier`, the PKCE code verifier, and `resource`. The authorization server answers with an access token and possibly a refresh token. The client then sends its MCP requests to the MCP server with the access token, and communication continues with a valid token.